Lucía tests integrations for a build-automation company. She needs a fixture for the first reply a Model Context Protocol (MCP) server gives after a client asks to hear about tool changes and edits to one config file, and she isn't sure where the accepted items are listed.

In MCP 2026-07-28 that reply is `notifications/subscriptions/acknowledged`, which confirms a `subscriptions/listen` subscription. The notification types the server agreed to honor are listed in `params.notifications`:

```json
{
  "jsonrpc": "2.0",
  "method": "notifications/subscriptions/acknowledged",
  "params": {
    "_meta": {
      "io.modelcontextprotocol/subscriptionId": "listen-1"
    },
    "notifications": {
      "toolsListChanged": true,
      "resourceSubscriptions": ["file:///project/config.json"]
    }
  }
}
```

For subscription `listen-1`, this server honors tool list changes and updates to `file:///project/config.json`. A requested type that the server doesn't support is omitted from `notifications`. Lucía's mock server sends this fixture before any other message carrying that subscription ID, as the protocol requires.